**How do paging and resuming work on the chat list?**

*I expected newest chats first from the Claude Enterprise Compliance API. Also, how do I avoid re-reading everything on each run?*

List chats (`GET /v1/compliance/apps/chats`) returns the oldest first. It sorts ascending by the `order_by` field, which defaults to `created_at`, and breaks ties by `id`. Each response carries the cursor fields `first_id`, `last_id`, and `has_more`. To move toward newer chats, send the response's `last_id` back as `after_id` in the next request.

The same forward walk handles incremental exports. Save the `last_id` of the final page, then begin the next run by passing it as `after_id`. With `order_by=updated_at`, that run returns brand-new chats plus older chats that got a new message, changed projects, or were deleted in claude.ai.